Turning a request for quote into a quote and producing the morning production numbers both pass through the same data-joining step in the Claude for Manufacturing plugin. The "RFQ to quote" sequence, Chain 1, runs that step second, between `customer-inquiry-intake` and `quote-build`. The "Morning plant pulse" sequence, Chain 3, runs it first and hands the result to `daily-production-report`. The skill occupying both positions is `data-consolidate`.